Auto-paging on Claude Admin API lists, meaning the SDK fetches each further page for the caller, has a different form in each of the eight SDKs:

- Python: the iterator that the list call returns
- TypeScript: `for await`
- C#: `page.Paginate()`
- Go: `ListAutoPaging`, read with `.Next()` and `.Current()`
- Java: `.autoPager()`
- PHP: `->pagingEachItem()`, in version 0.55.0 or later
- Ruby: `.auto_paging_each`
- Rust: `.auto_pager()`

Each of these walks every page of a list such as the members of an Anthropic organization.